A new hire inherits a script full of prompts beginning with slashes and can't work out which ones her team wrote. In the Claude Agent SDK, anything run by sending `/<name>` in a prompt is a command, and four kinds exist, differing in what backs them:

- **Built-in commands**, such as `/compact`, execute logic coded into the Claude Code process that the SDK runs.
- **Bundled skills**, such as `/code-review`, are prompt artifacts shipped with Claude Code.
- **Your skills** are prompt artifacts you author, each a directory containing a `SKILL.md` file.
- **Custom command files** are an older form: flat Markdown files in `.claude/commands/`.

Her team's work lives in the last two kinds, so those are the files to open. The first two come with Claude Code.